PlayMCP, as its listing in the Claude marketplace describes it, lets users gather MCP servers into a toolbox and then use them through the Connector. The listing says that a variety of MCP servers can be added, and it singles out Kakao services registered in PlayMCP as included among them. In the listing's own words: "You can add a variety of MCP servers, including Kakao services registered in PlayMCP, to your toolbox and use them through the Connector."